**A sidecar rewrites our proxy token on disk every so often. How do I get the Claude Code self-hosted runner to pick up the new value?**

Point `--proxy-authorization-file <path>` at that file. This is the flag meant for a token that another process rotates in place: the runner, which executes Claude Code cloud sessions on your hosts, reads the file for every connection to your egress proxy and uses its trimmed contents as the `Proxy-Authorization` header value. The matching environment variable is `SELF_HOSTED_RUNNER_PROXY_AUTHORIZATION_FILE`, and the setting is unset by default.

Set `HTTPS_PROXY` or `HTTP_PROXY` as well, since the flag requires one of them, and run Claude Code v2.1.238 or later. It can't be combined with `--proxy-authorization-command`, so pick one. Self-hosted environments are a public beta for Team and Enterprise plans.